The README for a pottery-studio booking tool describes its new check on Anthropic's access events as "confirms the record is complete, accurate and faster to arrive". A reviewer asks which of those words hold.

None of the three follows from the check. Claude Platform's transparency log, a beta part of Access Transparency for eligible customers, proves only that what Anthropic committed to the log has not changed since. It does not prove that every access was recorded. It does not prove that a recorded event accurately describes the access.

The log also leaves the underlying feature as it was. What Access Transparency covers stays the same, and so does arrival time: events appear on the Activity Feed within 2 business days of the access. An accurate README line would read "confirms that events committed to the log have not been removed or altered".